**Formatting search results as Markdown or JSON text**

Results from `example_search_users`, the sample tool in the mcp-builder Node/TypeScript guide (anthropics/skills, v1 of `@modelcontextprotocol/sdk`), are rendered according to what the caller requested. A Markdown request yields a top heading with the query, a count of users found and shown, and one section for each user titled with the name and the ID in parentheses. A JSON request yields the structured `output` object passed through `JSON.stringify(output, null, 2)`. Either way the string ends up in the variable `textContent`.

```typescript
lines.push(`## ${user.name} (${user.id})`);    // Markdown branch
textContent = JSON.stringify(output, null, 2); // JSON branch
```